**Is the error type accessor named the same in every Claude SDK?**

*We call the Claude API from services in several languages. Our Python code reads `e.type` to get strings like `"rate_limit_error"`. Can the other teams copy that name?*

Some can. The API error type string is the name the Claude API gives to a category of error, and these six SDK languages expose it as follows:

| SDK language | Accessor |
|---|---|
| Python | `.type` |
| TypeScript | `.type` |
| Ruby | `.type` |
| PHP | `.type` |
| Java | `.errorType()` |
| Go | `.Type()` |

Your TypeScript, Ruby and PHP teams keep the `.type` property name. Java developers call the method `.errorType()`, and Go developers call the method `.Type()` with a capital T. Each accessor returns the API error type string.